Kenji builds an indie game alone and runs a Discord community for playtesters. Bug reports arrive while he is cooking or out walking, and nothing happens until he returns to his desk and relays them to Claude Code. He wants outside messages to reach the running session without him carrying them over.

The fit is an MCP server acting as a channel. MCP servers, built on the open source Model Context Protocol, give Claude Code access to tools, databases and APIs. A server can also work as a channel, which pushes messages into the Claude Code session. Claude then reacts to external events while the user is away, and those events can be Telegram messages, Discord chats or webhook events. For Kenji, a playtester's Discord message arrives in the session and Claude responds to it. He should verify that he trusts the server, because servers that fetch external content can expose him to prompt injection risk.